# Code Review Notes for a Zoom Meeting Tracker

A small service tracks Zoom meetings and looks them up by UUID. These notes check it against `build-zoom-rest-api-app`, the REST skill of the partner-built Zoom plugin (anthropics/knowledge-work-plugins).

**Note 1: the trigger.** The service currently runs this line:

```javascript
setInterval(() => getMeetings(), 60000);
```

A poll every minute wastes API quota. The skill recommends receiving webhook events in real time. Its handler, `app.post('/webhook', ...)`, tests `req.body.event === 'meeting.started'`, passes `req.body.payload` to `handleMeetingStarted`, and responds with status 200.

**Note 2: the path.** The service encodes UUIDs once. Any UUID that starts with `/` or includes `//` must be double URL-encoded, so `/abc==` has to appear as `%252Fabc%253D%253D` and not as `%2Fabc%3D%3D`:

```javascript
const uuid = '/abc==';
const encoded = encodeURIComponent(encodeURIComponent(uuid));
const url = `https://api.zoom.us/v2/meetings/${encoded}`;
```

**Note 3: the host.** The service calls the global host, which is valid, since `https://api.zoom.us` can always be used regardless of `api_url`. That field arrives in the OAuth token response and indicates the user's region. The skill advises regional base URLs for data residency compliance, and they take the form `https://api-<region>.zoom.us/v2`. The prefixes are `api-us` for the United States, `api-uk` for the United Kingdom, `api-eu` for the European Union, `api-ca` for Canada, `api-au` for Australia, `api-in` for India, `api-sg` for Singapore and `api-sa` for Saudi Arabia.